Comparing the tokens attributed to users with those attributed to service accounts doesn't require a row for every individual identity. The Claude API's Get Token Usage By Dimension endpoint, in beta, can total usage by kind of identity: `user_actor`, `service_account_actor`, `federated_actor` or `api_actor`. The kind agrees with `actor.type` on rows where `actor` is set. You read it from `group.actor_type` after grouping by `actor_type`:

```
GET /v1/organizations/analytics/usage?starting_at=2026-03-01T00:00:00Z&group_by[]=actor_type
```